**`reconnectMcpServer()` and `reconnect_mcp_server()` in the Claude Agent SDK**

`reconnectMcpServer()` is the TypeScript Agent SDK call for retrying an MCP (Model Context Protocol) server connection manually. The Python SDK's counterpart is `ClaudeSDKClient.reconnect_mcp_server()`. These calls give the application its own way to retry, for example once a remote server reports `"failed"` after five unsuccessful reconnection attempts. They aren't the only route back, since Claude Code also keeps retrying a `"failed"` HTTP or SSE server in the background after a transient error.